Ray sells pool supplies, his heaters sell nothing in February, and he does not want them marked for clearance. When an owner has named a season for an item or category, the inventory-planner skill in Anthropic's small-business plugin puts a zero-velocity (not selling) item on a dated watch list instead of the slow-mover list. The decide-by date is the season start minus the lead time:

```
Pool heater, 400k BTU        SKU PHT-400
  Velocity      0/day (28d) — Ray says the season starts around May 15
  On hand       4 units
  Decide by     April 10 — 35-day lead time from the season start
  Status        WATCH, not a slow mover
```

The owner must name the season; it is never inferred from a quiet month or from what the item sounds like. The entry must carry a date. If the decide-by date arrives with still no sales history, Claude asks rather than sizing an order from a season that has not started.